**Loading a plugin's skills and hooks without its MCP config (Claude Agent SDK, TypeScript)**

Some hosts handle a plugin's MCP (Model Context Protocol) connections on their own and want only the skills and hooks from the plugin path. Release 0.3.172 of the Claude Agent SDK for TypeScript let such a host keep the engine from re-reading that plugin's `.mcp.json`. The choice is made plugin by plugin in the `plugins` option, by setting `skipMcpDiscovery: true`.